**My manager wants a date. If I submit the application from our vendor's link today, is approval more or less instant?**

Plan for a wait. Anthropic reviews each application for zero data retention or Enterprise Frontier Safeguards (EFS, in beta) that comes in from a vendor's link, and the review can take several weeks. The application is meant for established organizations that Anthropic can verify from public records, so check that your company fits that description. Before you start, find out whether Anthropic has already approved your company. If it has, you don't apply again: you link your organization through the vendor's link, skip the application, and move on to finishing setup.